A freelance red-teamer is most interested in safeguards that have not shipped yet, and she assumes that a bounty only ever covers what is already in production. Anthropic's Model Safety Bug Bounty Program has room for both. Its main work is finding universal biological jailbreaks, meaning techniques that succeed across a wide range of prompts, that surpass Anthropic's Constitutional Classifiers system. Within that overall Program, Anthropic also occasionally runs targeted programs to test the robustness of classifiers that it hopes to launch in the future. These targeted efforts are occasional, while the overall Program is ongoing. The Program runs through HackerOne, and she joins it by applying, with accepted applicants receiving a HackerOne invite.